While waiting at her daughter's swimming lesson, Amira gets a bug report about a broken date picker in her shop's codebase. Her habit is to email herself a reminder and deal with it at night.

She can instead start a Claude Code cloud session, a session that runs on cloud infrastructure, straight from the Claude app for iOS or Android. GitHub needs to be connected first, and she must be signed in with a claude.ai account. Then:

1. Open the **Code** tab.
2. Select the repository and the branch.
3. Describe the task, such as fixing the date picker.
4. Submit it.

A cloud session keeps running after she puts the phone away, so she can go back to watching the lesson and check progress in the app later.